# Runbook: tracing one developer's failure in Claude apps gateway audit events

A developer reports that Claude Code failed while using the Claude apps gateway. Work through the JSON audit events in your log aggregator.

**1. Look for a session.** Search `session.mint` and `session.refresh` for the developer's address. Successful ones include `email`, `sub`, `client_ip`, and the result. Note the `client_ip`. The sign-in events `device.authorize`, `device.verify`, `device.callback`, and `device.token` are also emitted.

**2. Search denials by IP, not by name.** `access.denied` and `auth.denied` have no user identity to record, so they give the client IP and a reason, and `auth.denied` adds the request path. An IP search misses `access.denied` events with reason `client_ip_unknown`, which have no IP since the connection lacked a peer address while an `access_control` list was set. Reason `xff_unparseable` shows you the `X-Forwarded-For` entry the gateway failed to read.

**3. Read the `inference` event.** It states the response status and which upstream handled the request. Quote `upstream_request_id` or `upstream_cloud_request_id` when contacting that upstream's support. If a field is missing, check the Claude Code version on the gateway server: `upstream_cloud_request_id` needs v2.1.311 or later and `upstream_request_id` needs v2.1.295 or later.

**4. Scan the remaining event types.** The gateway also emits `spend.blocked`, `managed.serve`, `config.load`, `access.public_client`, `desktop_bootstrap.serve`, `desktop_bootstrap.denied`, `admin.denied`, `admin.limit.upsert`, and `admin.limit.delete`.